Permission problems in a platform build of a Zoom Video SDK Unity app call for a settings check and a new round of testing. The developer should look at the target platform's build settings and confirm that microphone and camera permissions are in place. Testing should be repeated on clean devices, where the permission prompts are fresh. This advice comes from "Unity Common Issues", the troubleshooting guide in the Video SDK skill of the Zoom plugin for Claude, which Anthropic's `knowledge-work-plugins` repository hosts.